**My teammate can't see Linked/Unlinked in the Console**

*On the Claude Console's User profiles page I see a link status and an Unlink option for each customer of our Claude Platform OAuth app. My colleague sees neither. Bug?*

Check your colleague's role, because this is expected for anyone who isn't an Admin. The link statuses and the **Unlink** action appear only to members with the Admin role.

The statuses describe a user profile's connection, meaning the record that ties a customer's Claude organization to the profile in linked billing (beta):

- **Linked:** the profile has an active connection.
- **Unlinked:** the profile had a connection, and it has ended.
- **Not linked:** the profile was never linked.

**Unlinked** and **Not linked** sound alike, but only the first implies an earlier link.